**Required fixes and quieter changes: a review of a two-service migration to Claude Opus 5.6**

A pull request moves two Python Messages API services to `claude-opus-5-6`. The editing service comes from Claude Opus 4.1 and the summary service from Claude Opus 4.6.

**Blocking, editing service.** The diff still declares the text editor tool like this:

```python
tools = [{"type": "text_editor_20250124", "name": "str_replace_editor"}]
```

No version other than `text_editor_20250728` is accepted by Claude Opus 5.6. Use that type with the name `str_replace_based_edit_tool`, and take out the code that uses the `undo_edit` command.

**Blocking, editing service.** Oversized requests are caught only as 400 errors. That matched Claude Opus 4.1, which, without the `model-context-window-exceeded-2025-08-26` beta header, refuses a request whose input plus `max_tokens` is larger than the context window. Claude Opus 5.6 accepts it if the input fits and stops the response when the window is full. Add a branch for that stop reason:

```python
response = client.messages.create(...)

if response.stop_reason == "model_context_window_exceeded":
    # Handle context window limit appropriately
    pass
```

**Blocking, summary service.** Its requests include `speed: "fast"`, the fast mode setting. Claude Opus 4.6 can accept that value and still run at standard speed, so it may have gone unnoticed. With Claude Opus 5.6 the outcome is premium pricing where fast mode is available and an error where it isn't. This service needs only standard speed, so remove the setting.

**Optional, editing service.** The code execution tool is declared as `code_execution_20250522`. Consider upgrading it to `code_execution_20260521` while the tool list is open.